The Aikido Security plugin for Claude Code, according to its marketplace listing, scans files in real time by way of the Aikido MCP server. The listing also describes a second role beyond detection: the plugin guides Claude to fix the issues that it finds before those issues ship.